A developer at a recipe-planning startup has inherited a reporting script and wants a quick check of how much Claude the company used on each day of one week. The smallest useful call goes to the usage endpoint of the Usage and Cost API, the legacy reporting API for Claude Console organizations. The time range and the bucket width, meaning the interval into which usage is aggregated, are query parameters:

```bash
curl "https://api.anthropic.com/v1/organizations/usage_report/messages?\
starting_at=2025-01-08T00:00:00Z&\
ending_at=2025-01-15T00:00:00Z&\
bucket_width=1d" \
  -H "anthropic-version: 2026-10-21" \
  -H "x-api-key: $ANTHROPIC_ADMIN_KEY"
```

Here `starting_at` and `ending_at` span seven days, and `bucket_width=1d` asks for daily figures. `$ANTHROPIC_ADMIN_KEY` holds an Admin API key. If he later writes a new integration, the beta Usage and Cost Analytics API is the one to build on.